Widgets and a setup fee on the same bill are two records with identical fields. To extract both through the Claude API in Python, describe the record once as a Pydantic model and list it inside a parent model:

```python
from pydantic import BaseModel

class LineItem(BaseModel):
    description: str
    quantity: float
    unit_price: float

class Invoice(BaseModel):
    customer_name: str
    line_items: list[LineItem]
```

The record class is not passed separately. A call to `client.messages.parse()` in the Anthropic Python SDK sets `output_format=Invoice` and nothing more for the schema, since `Invoice` already references `LineItem`. Making the response follow this nested schema is the job of structured outputs.